A market research firm charts how often its staff have Claude search the web. After a refresh in late November 2026, the line steps upward from November 17, and a few saved daily totals no longer match a fresh pull.

A correction in the Claude Enterprise Analytics API can explain both effects. In the List User Activity endpoint, the top-level `web_search_count` used to miss some searches because it didn't count every search tool that Claude uses in chats. The fix includes those searches, most of which come from Chat and Cowork unified, so the number can be higher.

Data for November 17, 2026 (UTC) and later is covered, and values already pulled for those days can change. Earlier days keep the old counts. The developer should pull the covered days again and annotate the chart at that date.